No batches at all is a stricter requirement than no new batches. On Claude Platform on AWS, an IAM Deny on `aws-external-anthropic:CreateBatchInference` closes `POST /v1/messages/batches` and leaves the remaining batch routes undenied. Metadata reads and result downloads fall under `aws-external-anthropic:GetBatchInference`, and enumeration falls under `aws-external-anthropic:ListBatchInferences`. Cancellation and removal map to `aws-external-anthropic:CancelBatchInference` and `aws-external-anthropic:DeleteBatchInference`. A workspace that must never hold batches needs those four denied too.